An empty Agent Skill, one that exists but has zero versions, is something the Claude Skills API beta lets you produce by deleting the Skill's last version. The current API blocks that step and answers with a 400 error, so you must add a new version first or remove the whole Skill. In the current API, a Skill emptied during the beta is left out of list responses and `GET /v1/skills/{skill_id}` returns a 400 error until you upload a version to it. The permissive behavior applies only to requests sent with the `skills-2025-10-02` header.